Can a dependency list show which Amazon Bedrock integration a Claude project uses before it migrates to Claude Platform on AWS? In Go it can: the path with `/v2/`, `github.com/anthropics/anthropic-sdk-go/v2/bedrock`, belongs to `bedrock-mantle`, and `github.com/anthropics/anthropic-sdk-go/bedrock` belongs to `bedrock-runtime`, which the AWS SDK can call as well. Other languages share one package across both integrations: Rust has `anthropic --features bedrock`, Java `com.anthropic:anthropic-java-bedrock`, C# `Anthropic.Bedrock`, TypeScript `@anthropic-ai/bedrock-sdk`, and Python `anthropic[bedrock]`.